# Decision guide: launching Claude Code from the root or from a package

In a monorepo or large codebase, the directory in which you run `claude` settles three things for the Claude Code session: which files Claude may read and edit without an additional permission grant, which CLAUDE.md instruction files enter context at startup, and which project settings apply.

| Question | Repository root | A subdirectory |
| :- | :- | :- |
| What can Claude reach? | Every file | Only that subtree, until you grant more |
| Which CLAUDE.md files load at launch? | The root file alone; files in subdirectories load on demand | The directory's own file and those of its parent directories |
| Which work suits it? | Tasks that cross several packages or subsystems | Work confined to one package or subsystem |

**The change stays in one package.** Launch there. In a monorepo with `api`, `web` and `shared` packages, a session started in `packages/api/` gets `packages/api/CLAUDE.md` and the root `CLAUDE.md`, and none of the instructions from `packages/web/`.

**The change spans several packages.** Launch at the root, where every file is available and each package's instructions can arrive on demand.

**The change is mostly in one package but needs a neighbor.** Launch in the package and widen access with the `--add-dir` flag or the `additionalDirectories` setting. Either one lets the same session read and edit a sibling package or a different repository.

One exception deserves attention before you pick a subdirectory. CLAUDE.md files come down from parent directories, but project settings in `.claude/settings.json` are not inherited in that way. A session in `packages/api/` that picked up the root `CLAUDE.md` shouldn't be assumed to have picked up the root settings file by the same route.